The legal-response skill in Anthropic's legal plugin places an escalation check ahead of any drafting. It tells Claude to evaluate, before generating a response, whether the situation has characteristics that should not use a templated response. Those characteristics are called escalation triggers. The skill defines a universal set that applies to all categories, plus category-specific sets for data subject requests, discovery holds, vendor questions, NDA requests and subpoenas.